**`thread`: two cases where async tools should go without it**

`thread` runs a Claude Messages API conversation on a message thread, and two async tool situations call for leaving it out. One is slow calls: threads are short-lived, so a late result (sent after a call's first result) can arrive after expiry and return a 404 error. If most of yours would, skip `thread`. The other is a call still running at a `compaction` block. Also expect the 404 `thread_not_found` error for a late result on a thread that starts at a `compaction` block.